An advertising agency's cleanup script removes Claude projects and files once a campaign ends. Some deletes return 403 although the key holds the delete permission. The developer creates another key with the same scopes and sees the same failure.

A 403 from the Claude Compliance API is not always about scope, the set of permissions on a key. On a project in the new projects experience, the project and file deletes can also return a 403 because the delete is refused by organization settings. This response usually carries an error code.

The script should look for that code in `error.details.error_code` before assuming a key problem. When no code is present, the message tells the responses apart: a scope failure on a delete endpoint shows `Got:` with the key's scopes and `Needed:` with the required one.